"Target the release branch" is the line that Lucas, a tech lead, keeps in a text file and pastes at the top of every request to Claude. The one time he forgot, the work landed against the wrong branch.

With Claude Code Projects he sets that context once. Projects are in public beta on Pro, Max, Ultra, Team, and Enterprise plans. A project is an ongoing conversation where Claude coordinates related work and starts a thread, meaning a separate session, for each task.

Every new thread starts with the project's instructions. Lucas states his branch rule there a single time, and it reaches all of the threads that Claude starts. He can then send tasks to the project conversation without pasting the reminder in front of them.